**`error.details.error_code` on a 400 message read (Safety Cases API)**

The field `error.details.error_code` gives the cause when a Safety Cases API message read, meaning a request to read a flagged message, returns a 400 error:

* `cmek_key_disabled`: your customer-managed key refused the read.
* `storage_bucket_unreadable`: your bucket refused the read.
* `customer_storage_refusal_unattributed`: either the key or the bucket refused it, and Anthropic can't tell which, so check both.

Fix the cause and try again. Contact your Anthropic account team if the error continues.